**What Claude sees when scoping a trial forecast**

Background that a person supplies for a trial forecast counts as confidential by default, and the exception is material that is plainly public, such as a publication or a press release. When such background exists, it sits in `intake/notes/background.md`. Claude reads it together with the verbatim request in `question.md` and the registry record of the trial being forecast, `raw/ctgov/{{focal_nct}}.json`, where the placeholder stands for the trial's NCT id. This reading list and the confidentiality rule are set by `forecast_scope.md`, the scoping prompt of the Clinical Trial Forecast skill in anthropics/life-sciences.